**Can ScheduleWakeup fire after 10 seconds?**

*Agent SDK, TypeScript. Want a 10-second wake-up with `ScheduleWakeup`. Possible?*

No. The Claude Code runtime clamps `delaySeconds` to a range of 60 to 3600 seconds, so one minute is the shortest delay and one hour is the longest. A request for 10 seconds is raised to 60, and a request above an hour is lowered to 3600.

```typescript
delaySeconds?: number; // required unless stop is true
prompt?: string; // required unless stop is true
```

Those are two of the fields of `ScheduleWakeupInput` in the TypeScript Agent SDK. `ScheduleWakeup` is one-shot: it fires the given `prompt` once, after the delay has passed. It is also the tool behind Claude Code's self-paced `/loop` command.